A marketing agency retired its old campaign-archive add-on for Claude Desktop. The Owner removed it from the organization's settings on Monday, but on Thursday a copywriter mentions that she is still using it.

That is the expected result of deleting an uploaded desktop extension, a local MCP server that members install in Claude Desktop. On Team and Enterprise plans, opening the three-dot menu on the extension's row in **Organization settings > Connectors**, choosing **Delete** and confirming removes the extension from the organization. Copies that members installed stay on their computers and keep running while the allowlist is off. With the allowlist on, Claude Desktop checks installed extensions against the organization's list and turns off those installed from the directory that aren't listed, along with any installed from an `.mcpb` file.